**Why some Claude Code skill names contain a colon**

A skill name shaped like `plugin-name:skill-name` carries a namespace in front of the colon, and that prefix lets several installed bundles live side by side in Claude Code. Each bundle packages skills together with MCP servers, subagents, and hooks, so you install one unit instead of adding the pieces separately. Claude Code's term for such a bundle is a plugin.